During intake for a new engagement, outside counsel picks a confidentiality level above the ordinary one and then asks where the reasoning gets written down. The employment-legal plugin in Anthropic's claude-for-legal repository offers three levels for a matter: standard, heightened and clean-team. Its matter-workspace skill ends the `matter.md` template with a section called "Notes on confidentiality", meant for matters at the heightened or clean-team level. Three things belong there: why the matter has that level, who may see the matter files, and whether cross-matter context is permissible even if it is globally on. The last item refers to the `Cross-matter context:` flag in the practice-level CLAUDE.md, which governs whether a skill may read files across matter folders. The note lets counsel state a position for this single matter.